Only one of the Claude Messages API's two compaction methods works while async tool results are in the history. As long as `messages` hold a running result or a late result, even from calls that ended, compaction on demand fails with `` `compaction` cannot be used with a running or late `tool_result` ``. The method that works is the `context_management` edit called compaction at a token threshold. It has one exception: a request whose `messages` include a `compaction` block returned by compaction on demand can't use it either.